**Describing and versioning a Claude Code plugin marketplace**

A maintainer who wants users to see what a Claude Code plugin marketplace is for sets the optional top-level `description` in `marketplace.json`; leaving it out draws a warning from `claude plugin validate`. The manifest's version goes in `version`. Either value can live under `metadata` instead, as `metadata.description` or `metadata.version`. To pick the directory that bare plugin source names resolve under, set `metadata.pluginRoot`. Editor autocomplete comes from a JSON Schema URL in `$schema`, a key that has no effect when Claude Code loads the file.

The alternate location looks like this:

```json
"metadata": {
  "description": "Plugins for the data team",
  "version": "2.0.0"
}
```